The GitHub push-access check in the developer portal for Anthropic's directory (claude.ai/directory/manage) asks GitHub whether your connected account can push to the plugin's repository. It runs before five actions: creating a submission, submitting it, publishing the plugin, relisting the plugin, and turning on auto-publish. When the portal can't confirm that the account has push access, the action stops and a message explains the problem.